A large `max_tokens` value should be paired with streaming when you call the Claude API through the Anthropic TypeScript SDK. The reason is the network between your code and Anthropic. Some networks might drop a connection that has been idle for a certain period. If that happens during a non-streaming request, the call can fail or time out, and no response from Anthropic arrives. For longer-running requests, consider the streaming Messages API.